A recipe platform's internal audit page prints lines like "Sam updated this control at 09:12." Some rows have no person to name, and one of them seems to be stamped later than the moment the team remembers things shifting.

The rows come from `org_security_control_attestation_updated` activities in the Activity Feed of Claude's Compliance API, which track attestations for security controls on the Security posture page. Two standard fields explain the odd rows. The `actor` is a `user_actor` when a person made the change and a `system_actor` when it was automatic, as with the `lapsed` action. The meaning of `created_at` follows the same split: for a person, it is the time of the change; for an automatic change, it is the time at which the change was recorded, which can be later than the change itself.

The page can label `system_actor` rows "recorded at" and `user_actor` rows "changed at."